**Our team has a mix of Claude Pro accounts and Anthropic API keys. Do the "Help Improve Claude" instructions work for both?**

They work only for the Pro accounts. The Anthropic Privacy Center's instructions for changing model improvement privacy settings, meaning the choice of whether Anthropic may use your data to improve Claude, are written for consumer products such as Claude Free, Pro and Max. They also apply when an account on one of those plans uses Claude Code.

Commercial products, such as Claude for Work and the Anthropic API, are covered separately. Don't apply the consumer steps to your API usage. Look up the guidance for commercial products instead.